# Worked Example: Adding UI to a Vertical in commerce-agents

Suppose a contributor wants to add a new piece of storefront UI to one of the four vertical examples in the anthropics/commerce-agents repository, the reference for shopping and merchant agents on Claude. The repository's CLAUDE.md shapes the work at each stage.

The contributor starts in `examples/<vertical>/`, which contains four folders: `api/`, `data/`, `storefront-web/` and `merchant-web/`. The verticals run on ports 8000-8003, 3000-3003 and 3100-3103, and `examples/` itself is the npm workspace. Anything the verticals' APIs and web apps have in common is found in `examples/demo_common/` and `examples/web-shared/`.

Next comes the mechanism. In this design, UI means presentation tool calls, which the server validates, fills in and streams as `ui` events. Because the core is domain-neutral, the vertical adds its UI through `PresentationExtension`, and its other domain details stay inside the vertical. If the work turned out to need a general mechanism, that mechanism would be defined once, in `commerce_common` or a role core, and shared by the Messages API, Claude Agent SDK and Managed Agents paths.

The sample content has its own rule. No real company, brand, product or person may appear: ACME and its lines are the only company, and every brand, prompt, schema and figure is invented. Two exceptions exist. Deployment and integration targets may be named in the README's "MCP connectors" section, and platform and SDK names may appear in `docs/deployment.md`, the README's deploying section and the platform tests. CC0 category photos are allowed when listed in the `IMAGE-CREDITS.md` beside them. Should the contributor be unsure whether an item is original enough, CLAUDE.md gives the instruction: "When in doubt, redesign rather than rename."